Whether an application calls `claude-opus-4-8`, `claude-sonnet-4-6` or `claude-haiku-4-5-20251001`, it can ask the Claude API to clear old tool results or earlier thinking blocks before the prompt reaches the model. All supported Claude models offer this capability. Its name is context editing, and because it is a beta feature, requests must carry the `context-management-2025-06-27` beta header.